**Q: In the Java SDK, is there a special Bedrock client class, or do I keep `AnthropicOkHttpClient`? I want Claude Opus 5.5 on the `bedrock-mantle` endpoint.**

You keep it and give it a Bedrock backend. For Claude in Amazon Bedrock, which serves the Messages API on `bedrock-mantle`, import `com.anthropic.bedrock.backends.BedrockMantleBackend` and pass `BedrockMantleBackend.fromEnv()` to the builder's `.backend()` method. The `fromEnv()` call is what makes the Java SDK read your environment, and it finds the region through the default AWS Region provider chain.

```java
import com.anthropic.bedrock.backends.BedrockMantleBackend;
import com.anthropic.client.AnthropicClient;
import com.anthropic.client.okhttp.AnthropicOkHttpClient;
import com.anthropic.models.messages.Message;
import com.anthropic.models.messages.MessageCreateParams;

void main() {
    AnthropicClient client = AnthropicOkHttpClient.builder()
        .backend(BedrockMantleBackend.fromEnv())
        .build();

    Message message = client.messages().create(
        MessageCreateParams.builder()
            .model("anthropic.claude-opus-5-5")
            .maxTokens(1024)
            .addUserMessage("Hello, Claude")
            .build()
    );
}
```

Check Amazon Bedrock model access in the AWS console first, because Claude Opus 5.5 is not listed as open to all customers.